`.networking(...)` on `BetaCloudConfigParams.builder()` sets the network access of a Claude Managed Agents (beta) cloud environment in the Anthropic Java SDK. Supplying a `BetaLimitedNetworkParams` object selects limited networking. Two builder flags, `allowPackageManagers` and `allowMcpServers`, permit package managers and MCP servers when set to `true`.

```java
var config = BetaCloudConfigParams.builder()
    .networking(BetaLimitedNetworkParams.builder()
        .allowPackageManagers(true)
        .allowMcpServers(true)
        .build())
    .build();
```

The resulting object is what `EnvironmentCreateParams.builder().config(...)` receives.